**Q: Only some of our API calls include `billing_policy`. How do I decide which ones get the beta flag, and is this available outside the Claude API?**

Use the parameter as the test. A request that sends `billing_policy` needs the Linked billing beta header, whose value is:

```
user-profiles-billing-2026-10-01
```

Requests that don't send `billing_policy` don't need that header, so those calls can stay as they are.

On platforms: the one listed for Linked billing is the Claude API, where its availability is beta. Linked billing is the Claude Platform OAuth feature that lets a customer link their Claude organization to your app so that the organization pays for the usage. Its endpoints, parameters and behavior can change during the beta.